**gpg says `no valid OpenPGP data found` on the Claude Desktop key file. Is gpg broken?**

The error points at the download, which either failed or returned the wrong content. `No such file or directory` from the same check means the same thing. Both can appear while you set up Anthropic's apt repository for the Claude desktop app on Linux (beta). First confirm that your network can reach `downloads.claude.ai`. Then download the signing key again and repeat the check:

```bash
sudo curl -fsSLo /usr/share/keyrings/claude-desktop-archive-keyring.asc https://downloads.claude.ai/claude-desktop/key.asc
gpg --show-keys /usr/share/keyrings/claude-desktop-archive-keyring.asc
```

A good result shows one fingerprint only, `31DDDE24DDFAB679F42D7BD2BAA929FF1A7ECACE`.